**Does the wording of my exception message matter? I always treated it as log noise that Claude never uses.**

It matters, because that text is what Claude reads. In a Python tool loop, `str(exc)` becomes the `content` of a `tool_result` flagged with `is_error`.

Consider a calendar agent on `claude-opus-5-6` asked to schedule a one-hour all-hands with 15 email addresses. The tool raises `ValueError("Too many attendees (max 10)")`, a message naming both the problem and the limit. The expected reply is:

```text
I tried to schedule the all-hands but the calendar only allows 10 attendees per event. I can split this into two sessions, or you can let me know which 10 people to prioritize.
```

The figure 10 reached the user through the error message; the tool's schema sets no attendee cap.